**Can someone share a prompt that gets Claude Cowork to explain a change in an activation funnel?**

This is the prompt from Claude Academy's "Metrics deep-dive to narrative" use case. Point Claude Cowork at the folder holding your metrics export and changelog, then paste:

```
Find the anomaly in this week's activation funnel. Segment by plan, platform, and signup source until you've isolated the driver, check it against what shipped in the same window, and write the "what happened and why" narrative with the two charts that prove it.
```

It asks for four things in order: locate the anomaly, segment to its driver, compare with releases from the same period, and write the narrative with two charts. It works with or without the Product Management plugin.